Two settings can be adjusted for the grep tool or the read tool of a Managed Agents agent on Amazon Bedrock: whether the tool is turned on, and which permission policy covers its calls. The Anthropic Terraform provider exposes them as `enabled` (Boolean) and `permission_policy`, and each may be left out. They sit in the `grep` and `read` entries under `tools.agent_toolset_20260401.configs` of the `anthropic_beta_bedrock_agent` resource.

```terraform
tools = [{
  agent_toolset_20260401 = {
    configs = [
      { grep = { enabled = false } },
      { read = { permission_policy = { auto = {} } } }
    ]
  }
}]
```